**What Terraform can read about a Bedrock memory store**

Ten pieces of information about an Amazon Bedrock memory store, the named container that holds agent memories, can be read but not set in a lookup with the public beta Anthropic Terraform provider. Identifiers come as `id` and `resource_arn`; labels as `name`, `description` and `metadata`; times as `created_at`, `updated_at` and `archived_at`. The creator is in `created_by`, and the place where memories are kept is in `backend`. Together these are the read-only attributes of the data source `anthropic_beta_bedrock_memory_store`.